A support answer from a Claude chatbot should rest on the information supplied to it and should agree with company policy. Grounding comes from citations and fact-checking mechanisms, the measures used to reduce hallucination. Agreement is confirmed by comparing the agent's responses with your policies and with established facts, a guardrail known as cross-checking information. A customer service deployment can apply the two together.